A travel-booking backend extracts check-in times and cancellation terms from hotel policy documents. Requests succeed and the data looks fine, but the supporting passages that the interface should display are mostly missing. The system prompt ends with "Return only a JSON object, no other text."

That instruction is the likely cause. With citations enabled in the Claude API (`citations.enabled=true` on each `document` block, so that claims come with pointers to passages), a prompt demanding JSON alone triggers no error. The response, however, might include few citations or none. This applies whether the instruction sits in the system prompt or in a user message.

Remove the JSON-only wording. Ask Claude to reply with one line per field in the form "field: value" and to cite the document for each line. The backend can assemble JSON from those lines, checking that every field has both a value and a citation.